"Cost per session by type of output" is a section found in each smart report, the Claude Enterprise feature that analyzes how a team uses Claude and what that use costs at list price. For every kind of output, the section gives the average spend per session. Readers use it to see what is cheap to produce and what is expensive.